The accepted range of `expiresInSeconds`, the Claude Files API setting for when an uploaded file expires, runs from 3,600 to 7,776,000. Those bounds equal 1 hour and 90 days, measured from the upload. Only whole numbers of seconds are valid. In the Anthropic Java SDK the value is set on the `FileUploadParams` builder, it can't be changed afterwards, and it does not guarantee deletion.

```java
FileUploadParams.builder()
    .file(Paths.get("/path/to/doc.pdf"))
    .expiresInSeconds(3600L) // minimum; the maximum is 7776000L
    .build();
```